**Q: To ask the hosted research agent a follow-up, I have to resend the whole chat history in the request, right?**

No, send only the new prompt. With the hybrid server in the Claude Cookbook's "Hosting your agent" notebook, which hosts a Python Claude Agent SDK research agent, you continue a conversation by POSTing to the same `/sessions/{session_id}/messages` path that you used before:

```bash
curl -N -s -X POST http://localhost:8000/sessions/demo-1/messages \
  -H 'Content-Type: application/json' \
  -d '{"prompt":"Tell me more about the second one."}'
```

The server resumes the session, meaning the stored conversation of prompts, tool calls and results, so the agent remembers earlier turns. In the notebook's run on `claude-sonnet-4-6`, the agent took "the second one" to be context engineering, the second trend from its previous answer. One-shot `docker run` mode can't do this, because each run starts a fresh session.